# Briefing: what the Anthropic C# SDK's tests cover

**Frameworks.** The SDK's libraries multi-target modern .NET and `netstandard2.0`, so building them takes a .NET SDK no older than the newest target framework. Tests execute on .NET and on `net472`. The `netstandard2.0` build is exercised by the `net472` run, which CI performs on Windows. As a result, each side of a `#if` is tested somewhere. The repository's CLAUDE.md names `#if NET` / `#if !NET` as the convention for such framework splits, enclosing only the differing fragment. It cautions that `*_OR_GREATER` symbols are easy to misjudge, so a contributor should confirm which targets define one before depending on it.

**The mock server.** Running `./scripts/test` first launches a Node-based mock API server through `./scripts/mock` on port 4010. The environment variable `TEST_API_BASE_URL` can point the tests elsewhere.

| Tests | Requirement |
|---|---|
| Generated `Services` tests and their `*MultiClientTest` wrappers | Talk to the mock server |
| Generated `Models` tests and everything else | Run without the mock server |
| Live tests against real cloud providers | Run only with `ANTHROPIC_LIVE=1` |

**Breaking-change detection.** CI also reuses tests as a compatibility check. `./scripts/detect-breaking-changes` compiles the generated `Services` and `Models` tests found on `main` against the branch under review.

**The known gap.** That check sees nothing beyond the generated API surface. Authors are responsible for calling out any break in hand-written public API, namely helpers, adapters, credentials and platform clients.

**Reading a failure.** An author whose PR fails the breaking-change job should compare it with the base branch. An identical failure there, without the PR's changes, indicates pre-existing drift that is awaiting release, not something the PR caused.